**Building lead magnets from Claude**

Someone who wants to make AI-powered lead magnets and outcomes, change them later and keep them managed, all while working in Claude, will find a plugin offered for that purpose in the Claude marketplace on claude.com. The listing that promises these three actions belongs to Productised, and it sums the plugin up in the line "AI-Powered Inbound for Claude".